**`url_sources` and `content_too_large` for web fetch in the Anthropic C# SDK**

`url_sources` entered the Anthropic C# SDK in two places at two times. Version 12.48.0 (2026-09-15) added it to the web fetch tool, and version 12.54.0 (2026-10-07) added it to the `web_fetch` tool config of Managed Agents. `content_too_large` is an error code of the `web_fetch` tool, and it was added before either of those, in version 12.47.0 (2026-09-10).